A web agency inherits repositories from new clients, written by people it has never met. It already runs a Claude agent that analyzes data in Python with the code execution tool and never had to build a sandbox for it. The team assumes that an agent editing files and running tests in those repositories will be equally hands-off.

The tools differ in where they run. On Claude Platform, code execution (`code_execution_20260521`) runs server-side, so there is no client-side sandbox to manage. The text editor tool (`text_editor_20250728`) and the bash tool (`bash_20250124`) are client-executed: the agency's application controls which files and commands are accessible.

Because inherited code is untrusted, the text editor + bash agent should get a constrained working directory and a command allowlist, meaning a fixed list of the commands it is permitted to run.